A sports-statistics Q&A product leans heavily on reusing a large stored prompt, and its developer is forecasting costs for several Claude models. He assumed that reading cached content always costs a tenth of normal input, as it does on Claude Sonnet 4.6.

With prompt caching, the cache read price depends on the model:

- 10% of base input on models such as Claude Sonnet 4.6 ($0.30 per million tokens)
- 5% on Claude Opus 5.6, Claude Opus 5.5, Claude Sonnet 5.6 and Claude Sonnet 5.5
- 2.5% on Claude Fable 5.2, Claude Mythos 5.2, Claude Fable 5.1 and Claude Mythos 5.1

Applied to base input prices, a million cached tokens cost $0.10 on Claude Sonnet 5.6 (5% of $2), $0.20 on Claude Opus 5.6 (5% of $4) and $0.20 on Claude Fable 5.2 (2.5% of $8). His forecast needs one percentage per model.